A database administrator at a tutoring company is asked to design storage for the triggers that wake each student's study assistant. The calendar service sometimes sends the same notification twice, and he is unsure whether all students should share one queue.

This storage is what Anthropic's November 13, 2026 guide "Building always-on agents" calls the event inbox, the durable list that every event source writes to. The guide says the inbox should track the status of each event, and that events can be deduplicated based on unique identifiers from whatever sent them, so a repeated calendar notification carrying the same identifier can be dropped. A relational database works well, with every event appended as a new row. On the sharing question, the guide recommends starting with one inbox per user and splitting further if more parallelism is needed, which here means one inbox per student to begin with.